**How to Build a Lead Nurture Sequence With Anthropic's Marketing Plugin**

**1. Install the plugin.**

```bash
claude plugin marketplace add anthropics/knowledge-work-plugins
claude plugin install marketing@knowledge-work-plugins
```

**2. Run `/email-sequence` and choose lead nurture.** The plugin's email-sequence skill starts from a template of 4-6 emails over 3-4 weeks. It begins with value-first educational content and then identifies pain points. Solution positioning with proof follows, then social proof and results. The last two steps are calls to action (CTAs): a soft CTA for a trial, demo or resource, and a direct CTA to buy, book or sign up.

**3. Draw on CRM data if it is connected.** With a marketing automation tool or customer relationship management (CRM) system such as HubSpot or Marketo connected, the skill has Claude use lead scoring data to inform segmentation and exit conditions. Lifecycle stage data tailors the messaging for each segment. Claude also notes how to set enrollment triggers from CRM properties or list membership.

**4. Build the flow in the email platform if one is connected.** For an email marketing tool such as Klaviyo, Mailchimp or Customer.io, Claude is told to explain the setup as a flow or automation there. It flags platform-specific features like smart send time, conditional splits and A/B testing, and relates the branching logic to the platform's visual flow builder concepts.

**5. Pick a next step.** After delivering the sequence, Claude is to offer five options. You can have the copy or tone of one email revised, add a branching path for a specific scenario, get a variation for another audience segment, or have subject line A/B variants drafted. You can also request a companion sequence, such as a post-purchase follow-up for after the lead nurture converts.